**Can I make self-hosted Claude Managed Agents ignore the `expires_in` number from our token endpoint and trust only the JWT?**

Yes. Set `inference.credentials.exchange.expiry` (`CMA_INFERENCE__CREDENTIALS__EXCHANGE__EXPIRY`) to `jwt_exp`, and the server reads the exchanged gateway token's lifetime from the token's `exp` claim alone.

```yaml
inference:
  credentials:
    exchange:
      expiry: jwt_exp
```

The default value is `expires_in`, and despite its name it looks at both places: the server takes the earlier of the response's `expires_in` and the token's `exp` claim. The setting belongs to the token exchange, where the server trades a signed assertion for a model gateway token, so it applies only with `inference.credentials.supplier: oauth_exchange`.